A graduate student writing about why one-on-one teaching stays scarce wants a founder's view of the problem. Richard Zhang, co-founder of the education company Solvely.ai, describes it as a supply challenge. Schools spend half their budgets on teaching staff, he says, and yet most students still cannot get personalized education. The gap is widest for students juggling family, work, and their studies at once. Solvely was founded to address this challenge. Zhang's reasoning was that large language model (LLM) technology offered the first real opportunity to deliver personalized education at scale. From that came Solvely's mission: AI learning companions, now powered by Claude, that guide students through the learning process and help them build genuine understanding.